**Q: I seem to remember that the Runway (runway.team) connector for Claude has tools for both creating and approving fix requests. Have I got that right?**

Yes, you remember correctly. The Runway (runway.team) connector for Claude, which gives AI agents access to a team's Runway instance for mobile app releases, includes `create_fix_request` and `approve_fix_request`. It also has two fix request tools whose names begin with `get`. The four names, exactly as the claude.com marketplace lists them, are:

```
create_fix_request
approve_fix_request
get_fix_request
get_fix_request_form_fields_settings
```

The last name is the easiest to mistype, because it ends in `form_fields_settings`, with both "fields" and "settings" in the plural.